An output of 200K tokens exceeds what a synchronous Messages API call to Claude Opus 4.7 allows, since that limit is 128K. It does fit under the 300K-token beta limit of the Message Batches API, which is enabled by the beta header `output-300k-2026-03-24`. Besides Claude Opus 4.7, the header works with Claude Haiku 5.5, with Claude Sonnet 4.6, 5 and 5.5, and with Claude Opus 4.6, 4.8, 5 and 5.5.